Claude API statuses map to C# SDK exceptions in `Anthropic.Exceptions`. A 400 throws `AnthropicBadRequestException`, 401 `AnthropicUnauthorizedException`, 403 `AnthropicForbiddenException`, 404 `AnthropicNotFoundException`, and 409 `AnthropicConflictException`. Status 413 gives `AnthropicContentTooLargeException`, 422 `AnthropicUnprocessableEntityException`, and 429 `AnthropicRateLimitException`. A 504 is `AnthropicGatewayTimeoutException` and a 529 is `AnthropicOverloadedException`, while all 5xx responses fall under `Anthropic5xxException`. A 402 lacks its own class, so compare `StatusCode` after catching the class for all 4xx responses, `Anthropic4xxException`.